**Chained verification loop (Claude Code)**

A chained verification loop is an arrangement of Claude Code skills in which one skill calls another at its end, so several verified handoffs run end-to-end. Delba de Oliveira's July 22, 2026 article on verification loops says the chain runs the whole dev cycle on its own. The developer steps in only when something escalates back to them.